To find the cloud-run sessions of a classic project with the Claude Compliance API, call `GET /v1/compliance/apps/sessions/remote` with no project filter and compare each session's `claude_project_id` with the project's ID. Some sessions are missing from that unfiltered list. The workaround is needed because a classic project ID in the filter triggers a 400 whose message begins `project_ids[] does not take this kind of project yet.` Only projects in the new projects experience can be named in `project_ids[]`.